**I run a nightly sync of Claude Academy enrollments and only want what changed since the last run. What are the gotchas?**

The Admin API's `GET /v1/organizations/academy/enrollments` has four time filters. `updated_at[gte]` and `updated_at[gt]` give a time to read from, while `updated_at[lte]` and `updated_at[lt]` give a time to read to. All four require `order_by=updated_at`, which isn't the default, and a time that includes a time zone:

```
GET /v1/organizations/academy/enrollments?order_by=updated_at&updated_at[gte]=2026-10-08T18:04:10Z
```

The lower bound is loose. Both `gte` and `gt` can return enrollments whose last change came slightly before the time you sent. Your sync may therefore see a record that it already stored, so update existing rows by the enrollment's `id` and insert only new ones.